Finding out what customers are saying takes several inputs in Anthropic's Small Business plugin: public reviews, PayPal disputes, HubSpot tickets, email threads with complaint language, and reviews pasted or exported when no tool reads them directly. From these come three to five themes backed by verbatim quotes, a list of reviews awaiting replies, and a list of customers who went quiet. Drafted replies wait in their own approval queue, and the weekly brief receives the themes and rating direction. The work is done by `review-reputation`, run as Step 2 of `marketing-monday`.